An open ban on a Claude Platform user profile produces the value `banned`. One or more open enforcement actions with no ban among them produce `restricted`, and a profile showing nothing open reads `unrestricted`. These three values belong to `enforcement_status`, the one-value summary of Anthropic's restrictions and bans on the profile. Whether you create, retrieve, update, or list user profiles, each profile returned carries this field together with its companion, `enforcement_actions`.